**A timeout is a timeout, right? My HTTP wrapper retries all of them, including Linked billing token refreshes.**

Split them, because the two kinds need opposite handling when you refresh customer tokens for Linked billing in the Claude Platform OAuth beta.

A connect timeout, or any other failure to reach `auth.claude.com`, means that the refresh token never went out. You can send it again later.

A read timeout means that the request went out and no answer came in time. That refresh might still be running, so the token must not be sent again. After a read timeout, or after a lost answer that you can't recover, stop refreshing that customer and link them again. The caution matters because a replaced refresh token that arrives more than 30 seconds late ends the customer's connection.